Every time Danielle, an account executive, runs the company-briefing agent from Anthropic's Agent SDK workshop, she retypes "keep briefings under 200 words." She wants to say it once.

Stage 3 of the guided demo, a Python agent on the Claude Agent SDK, adds memory across sessions. She sets the third switch in `config.py` and keeps the other two on:

```python
ENABLE_TOOLS = True
ENABLE_SUBAGENTS = True
ENABLE_MEMORY = True
```

She runs `./workshop demo`, states her preference during the run and watches the console for a `save_memory` tool call, shown as `mcp__memory__save_memory`. Then she exits and runs the demo again. Before the agent starts, the console prints "Loaded memories from previous sessions:" with her note. The briefing from the agent, which runs `claude-sonnet-4-6`, should honor the preference without her repeating it.